**How to get from a target to candidate sequences in Binder Gauntlet**

Binder Gauntlet, in Anthropic's `anthropics/life-sciences` repository, designs miniprotein binders against a target domain with Claude Code. These are its steps 0 to 2, as the step catalogue (`steps.md`) lays them out. Paths are relative to the working folder.

**Before starting.** Record how each tool is called on your machine or image in `TOOLS.md`, starting from `TOOLS.md.example`. The catalogue describes only the generic shape of each command, and none of it is a real flag.

**Step 0: prepare the target (CPU).** Supply the target FASTA, the public structures and the alignment, if you built one. Claude Code trims the construct, picks the site and writes `target/README.md`, which lists the residues chosen and the reasons. If you work on a cluster, `target/` and `TOOLS.md` are then copied onto the work volume.

**Step 1: generate backbones (GPU).** Give the generator `target/`, the site residues and a length range, using the command line from `TOOLS.md`. It writes into `backbones/<batch>/` one model per candidate backbone, in complex with the target. Expect minutes to tens of minutes for a batch of 50–200; for candidates of 50–120 residues, memory stays well inside a 40 GB card.

**Step 2: design sequences (light GPU).** Run ProteinMPNN or SolubleMPNN, both from the LigandMPNN code base, across the entire batch folder. Keep the target chain fixed and ask for a few sequences per backbone. The outputs are `sequences/<batch>.fasta` and a table that maps sequence id to backbone. A batch takes seconds to a few minutes.

**Optional: join steps 1 and 2.** Two light steps that always follow one another can share a run, and this pair qualifies. The shape, with placeholders for your own commands, is:

```
step-one && step-two
```